Kwame is sitting at his terminal, inside a Claude Code conversation that he had earlier left running on its own. He tries to sign in to an MCP server that his team uses, and Claude Code refuses even though he is right there.

The refusal points to his version. From v2.1.208 through v2.1.212, background sessions rejected `/install-github-app`, the `/mcp` settings list, and MCP authentication actions even with a terminal attached. Claude Code v2.1.213 let all three work in a background session while a terminal is attached. In that release they were refused only when nobody was attached, with a message saying to attach and run the command again. On v2.1.213 or later, Kwame attaches to the session, for example from its row in agent view (the research-preview screen opened with `claude agents`), and runs the authentication action there.